**How Claude Desktop passes the identity provider's token to a gateway**

Claude Desktop, under gateway single sign-on, forwards the identity provider's token to the LLM gateway verbatim. It doesn't add claims, remove them, or rewrite them, so the gateway sees exactly what the provider issued. Any extra claim, such as a `groups` claim used for team-level budgets, has to be added on the identity provider's authorization server. If you want the app to request a scope outside the default set, set `scopes` in the `inferenceGatewayOidc` configuration key.